**Can a prompt make Claude quote just one sentence?**

*I keep telling Claude to cite only the relevant sentence from my search results, yet each citation comes back with the entire page. Is there better wording for the prompt?*

The cause is how your content is divided. In the Claude API, the text block is the minimal citable unit of a `search_result` block, the content type for passing your own retrieved documents. Claude cites whole blocks, not substrings. If a page sits in one text block, every citation of that result returns the full text.

Split the `content` array into smaller, focused text blocks and Claude gets finer citation boundaries. A page that covers authentication, rate limits and error handling can become three blocks. A citation about rate limits can then cover that block only, and its `cited_text` contains just that passage.